A network of science museums has a chat bot that posts a morning summary for IT staff. Its developer wants to add one line per Claude security control: a stable key, a readable label, and a status icon.

The Compliance API's Security posture results endpoint supplies all three for a Claude Enterprise organization. For each control that it lists, the response gives `id`, `display_name`, and the result in `rating`. The bot needs four icons, because `rating` is `passed`, `failed`, `not_attested` (a manual control with no attestation in effect), or `descriptive` (not rated). An attestation is a person's recorded statement about a control.

The summary should not claim to mirror claude.ai. The response leaves out some controls and some attestations, so it can differ from the Security posture page and from the Activity Feed.